Before the holiday rush, a toy manufacturer's developer wants one command that changes how an in-house add-on is installed across the company's Claude Enterprise organization. His existing script lists those settings with a Compliance Access Key, and he plans to add an update step.

The update step needs another credential. A Compliance Access Key with `read:compliance_org_data` reaches only the read endpoints of the Admin API's Plugins API, and only while the Compliance API is on. It can list a plugin's installation settings, but it can't alter them.

An Enterprise Admin API key with the `write:plugins` scope does the changing. That scope is what allows creating, changing and deleting plugins, changing a plugin's installation settings, and changing a marketplace's settings. The script can keep the Compliance Access Key for its listing step and load the Enterprise Admin API key for the update.